Each kind of outright failure in Claude's on-demand compaction (beta header `compact-2026-09-04`) has its own repair. Leftover summarized messages ahead of the summary block must go (400, `compaction_block_misplaced`). An altered block must be resent as the API returned it (400, `compaction_signature_invalid` or `compaction_content_mismatch`). A request with no `user` or `assistant` content needs a message (400, `compaction_nothing_to_summarize`). A passing server problem producing or reading a block deserves a retry (529 `overloaded_error`, `compaction_unavailable`). Read the message as well, since some 400s, including parameter conflicts with `compaction`, have no code. Where one exists, it is in `error.details.error_code`.